An agent loop that expects the same response every time it marks a call as running will break on the Claude Messages API. Sometimes Claude has more work and requests different tools, and sometimes it speaks to the user and ends the turn. Only when nothing is left to do or say before the slow result arrives does Claude call the `wait` tool, so an application using async tools can't count on that call following each `status: "running"` answer.